The TomTom Maps MCP Server is described in its Claude marketplace listing as a way to simplify geospatial development. According to that listing, it does this by giving access to TomTom's location services, and four are named: search, routing, traffic and dynamic map rendering. The listing also states that the server comes with native modules bundled.